**The sample Python async tool loop prints just `text` blocks. Can I store the same filtered list as the conversation history?**

No. Printing and storing are handled differently on purpose. A response from the Claude Messages API can have thinking blocks, so an async tool loop should put each response's whole `content` into `messages`, and Anthropic's sample loop does that. The filter applies only to display: the loop prints `text` blocks and nothing else. That has a side effect to know about. Text that comes back as a `thinking` block stays in the history, but the user doesn't see it. The sample also leaves out the `thinking` parameter, so add that yourself if you need it.